The tool list of a fleet-maintenance assistant has grown long, and its Go developer decides to give Claude a pattern-based way to search tools. She types the struct name, stops at the opening brace, and cannot tell what belongs inside.

One field belongs there. The regex variant of the Claude API's tool search tool is declared in the Anthropic Go SDK like this:

```go
search := anthropic.ToolSearchToolRegex20251119Param{
    Type: anthropic.ToolSearchToolRegex20251119TypeToolSearchToolRegex20251119,
}
```

The constant looks like a typing slip because `ToolSearchToolRegex20251119` occurs twice, on either side of `Type`, but that is its real name. The field is required because `Type` on the tool-search params is a string enum, unlike the `constant.*` type that lets other Anthropic-defined tools be written as `{}`. To send it, she wraps the param in `ToolUnionParam` with the matching `Of*` field and adds it to `Tools`.